"How much has the grant-proposal drafting tool cost us so far?" a nonprofit's director asks. The developer, whose organization runs the tool on API credits from a discounted Claude Team plan, has been guessing from the number of drafts produced each week.

The Claude Console already tracks this. Its Cost page, at `platform.claude.com/spending/cost`, is where Claude API spend can be followed, and checking it along with pricing is one of the ways to use a plan's monthly credits efficiently.

A different Console page answers the related question of what credit is available. The Billing page (`platform.claude.com/spending/billing`) shows the credits included with a Max, Ultra, or Team plan under **Promotional credits**, with their amount and expiry date.